**Why Claude can't post `/merge` or approve its own pull request in auto mode**

A comment such as `/deploy`, `/merge`, or `atlantis apply` works as an instruction to a bot or other automation, and Claude Code treats it that way. Posting one is blocked by default, and so is turning off CI checks, approving a pull request that is Claude's own, or merging one that lacks approval from any human. These blocks come from the auto mode classifier, the model that evaluates Claude's actions when the session uses the `auto` permission mode.